# Exercise: predict the result of six flagged-message reads

These six reads go to the Safety Cases API (beta) on Claude Platform. A Safety Case is a list of flagged messages that Anthropic sends an organization to investigate, and one lists both messages used here. Message A was sent with user profile P. Message B was sent with no user profile. The Enterprise Admin API key in rows 2 to 6 is one that can read user-profile messages. Only some such keys can, and only in some organizations.

Cover the last column and predict each outcome.

| # | Credential | Message | `anthropic-user-profile-id` header | Result |
| --- | --- | --- | --- | --- |
| 1 | Access token | A | Omitted | 404 |
| 2 | Enterprise Admin API key | A | P's ID | Correct request |
| 3 | Enterprise Admin API key | A | Omitted | 404 |
| 4 | Enterprise Admin API key | A | Another user profile's ID | 404 |
| 5 | Enterprise Admin API key | B | Omitted | Correct request |
| 6 | Enterprise Admin API key | B | P's ID | 404 |

**Row 1** fails because of the credential. An access token can't read a message that was sent with a user profile. The team can instead open the message's Transcript file, which Anthropic writes to the workspace's Case bucket if the workspace has one.

**Rows 3 and 4** fail because message A needs the ID of its own user profile in the header. An absent ID and a wrong ID give the same error.

**Row 6** fails for the opposite reason. Message B has no user profile, so the header must be left out.

All four failures share the 404 status, so diagnosing one means checking the credential type, whether the message had a user profile, and what the header carried.